Rising cost and a reviewer stuck on earlier conclusions are the two drawbacks of resuming one Claude Agent SDK session for a long time, since a resumed session keeps accumulating context on purpose. The Claude Cookbook scheduled repository reviewer (Python) handles this with a periodic reset, done weekly or after the repository's shape changes. A reset makes the following run start cold, meaning without a prior session, and produce a new baseline review. It takes one step: removing the session file stored next to the script, named `.last_review_session`.